Which field belongs in the log line? A developer at a car-sharing service is finishing a script that strips toolsets from retired city channels in Slack, and wants to record what each removal returned.

The toolsets are Claude Tag Bundles, named sets of access for Claude. An attachment of a Bundle to a channel or workspace is a Bundle target, and deleting it through the Claude Tag API (beta, only for Claude Enterprise organizations) yields this confirmation:

```json
{
  "type": "bundle_target_deleted",
  "bundle_target_id": "btgt_011CZkZpBv9yQd6wKhAr8MnU1CZkZwPd5fSj8tMxUr3ZcH",
  "id": "btgt_011CZkZpBv9yQd6wKhAr8MnU1CZkZwPd5fSj8tMxUr3ZcH"
}
```

`id` and `bundle_target_id` hold the same Bundle target ID, so either one works for the log, and `type` marks the object as a deletion confirmation. Neither field is the Bundle's `capp_` ID; the script has that already, because the request includes it. The confirmation covers one attachment only, and Claude retains the access through any other.